**Q: My classmate says `/research-start` in the Claude for Law School Clinics plugin hands you authoritative citations you can drop straight into a filing. True?**

Your classmate is mistaken. In Claude for Law School Clinics, part of Anthropic's claude-for-legal repository, `/research-start` gives leads and frameworks for the student to verify and develop. It explicitly does not provide legal citations as authoritative. The README gives two reasons, calling the limit both an ethical safeguard and a pedagogical feature. On the teaching side, it says that "students still learn to research and use judgment; they just start from a better place." Treat what the command returns as a roadmap, and verify each lead before relying on it.